**I heard there are skills that help a coding agent build MCP Apps, but I thought they were only for Claude Code. Can a different agent use them?**

They aren't limited to Claude Code. The MCP Apps skills work in any AI coding agent that supports the Agent Skills standard, and Claude Code is one such agent. They guide the agent through developing an MCP App, which is interactive UI that an MCP server renders inside a Claude conversation. You'll find the skills in the `plugins/mcp-apps` folder of the modelcontextprotocol/ext-apps repository on GitHub. The thing to check for your own agent is whether it supports Agent Skills; if it does, the MCP Apps skills work there.